Kenji runs a volunteer-led language exchange on Zoom. He is configuring an app to follow each session, and he needs to decide which notifications to turn on so that he knows when a session opens, when it closes, and who comes and goes.

The meeting-details-with-events guide in the partner-built Zoom plugin for Claude, part of the anthropics/knowledge-work-plugins repository, subscribes to four Zoom webhook events for this purpose. A webhook event is a message that Zoom sends to the app's endpoint when something occurs. The four are:

- `meeting.started`
- `meeting.ended`
- `meeting.participant_joined`
- `meeting.participant_left`

The first pair marks the beginning and end of the meeting, and the second pair covers arrivals and departures. Kenji selects these four when he adds the event subscription for his app in the Zoom Marketplace portal.